Joao Gordon sells hiking gear online and wants to restructure his search advertising before spring: a fresh campaign for boots, a few underperforming ads switched off, some irrelevant searches blocked, and a list of past customers to target.

Windsor.ai for Paid Media, a plugin in the Claude marketplace, lists Google Ads changes that cover this. It can create Search campaigns, ad groups, responsive search ads, sitelinks and callouts. It can pause or enable campaigns, ad groups and ads. Keywords can be added, paused or removed, and negative keywords added or removed. It can also build Customer Match lists. Per the listing, Claude asks Joao to confirm each change, and his new boots campaign and its ads would start paused or as drafts.